`max_iterations` operates on the entire run of the Claude SDK tool runner (beta), placing a bound on a loop that otherwise continues until Claude stops calling tools. Control at the level of a single turn is separate: the runner lets you retry a turn or change its parameters. The typical case is a truncated turn, which can be re-run after raising `max_tokens`. In Ruby, turns taken over with `runner.feed_messages(...)` are not counted by `max_iterations`, so count those yourself.